**What reporting do I get from Adspirer Retail Media Ads?**

Adspirer Retail Media Ads, the Claude marketplace plugin for Amazon Ads and Walmart Connect campaigns, provides analytics across eight measures: ACoS, TACoS, ROAS, CPC, CTR, conversion rate, impression share and spend. It also offers wasted-spend audits and search-term reporting, which its listing says are there "so you know where every dollar went." A further report type is placement-level reporting, which shows where an advertiser is winning impression share and where it is losing it.